A graduate student wants to send his first contribution to the pyvar project, hosted at github.com/fibtecltd/pyvar. His change touches the code that saves output, and he would rather understand the intended design than guess at it from scattered functions.

The Pyvar Arch Storage plugin in the Claude marketplace is aimed at someone in his position. Under "What's included", the plugin lists a single item, a skill named pyvar-arch-storage. The skill's description says it contains architecture notes for contributors to the pyvar codebase, and the topic of those notes is how pyvar stores results. Because the plugin contains only that one skill, adding the plugin to Claude with the Add to Claude button is how he gets the notes on result storage.